**After some admin work on telemetry destinations, my local scripts seem to run as the admin profile. How do I undo that?**

An `ant` CLI sign-in with `--profile` makes that profile the active one. From then on, Anthropic SDK clients and `ant` commands that don't name a profile pick it up, which explains your scripts. The exception is when `ANTHROPIC_API_KEY` is set, in which case they don't use the active profile. To go back, run `ant profile activate` with the profile that was active before you signed in as admin. The sign-in prints that earlier profile's name, so check its output if you don't remember it.